**Stop Work (Claude API, beta)**

Stop Work is a beta endpoint of the Claude API, called as `POST /v1/environments/{environment_id}/work/{work_id}/stop`. It stops a work item, which is a unit of work in a self-hosted environment. The call initiates a shutdown that takes one of two forms, graceful or forced. Graceful shutdown is the default, and the `force` body parameter selects the forced form.

```
POST /v1/environments/{environment_id}/work/{work_id}/stop
```